**Anthropic-managed Claude on Google Cloud: URL and auth for creating a Workspace?**

Post the JSON body to `claude.googleapis.com`, with your project in the path and a bearer token printed by `gcloud`:

```bash
curl https://claude.googleapis.com/v1/projects/$ANTHROPIC_GOOGLE_CLOUD_PROJECT/locations/global/claudeOrganization/invoke/v1/organizations/workspaces \
    -H 'Content-Type: application/json' \
    -H 'anthropic-version: 2026-10-21' \
    -H "Authorization: Bearer $(gcloud auth application-default print-access-token)" \
    -d '{"name": "Workspace Name"}'
```

On Google Cloud (Anthropic managed), the Claude API's Create Workspace path, `/v1/organizations/workspaces`, follows the `locations/global/claudeOrganization/invoke` prefix. The `Authorization` header carries the output of `gcloud auth application-default print-access-token`. Set `ANTHROPIC_GOOGLE_CLOUD_PROJECT` to your project before running the command. The body needs `name`, and can also carry optional fields such as `display_color` and `tags`.